An organization that wants to manage Claude Tag Bundle credentials programmatically has to be a Claude Enterprise organization, because no other kind has access. The interface for this work is still in beta and is identified by the beta header value `experimental-claude-tag-2026-10-21`. That value belongs to the Claude Tag API.